Phase 2, Ideation, uses Skill 1 and takes about 1 week in the complete workflow of the scientific-problem-selection skill in Anthropic's Bio-Research plugin. The phase works through relevant intuition pumps (Skill 1's tools for ideation), avoids common ideation traps, generates 2-3 project ideas, runs a preliminary literature search to calibrate scope, and selects the most promising idea. Its deliverables are a 2-page Problem Ideation Document, a list of 10-15 key papers, and a preliminary assessment of novelty and feasibility.